**We're about to ship a new version of our agent in Claude Managed Agents, but I want production sessions to stay on the old one for now. Do I have to clone the agent?**

Cloning isn't needed, because a session can be pinned to one agent version. In Claude Managed Agents (beta), a plain ID string in `agent` selects the latest version, whereas an object with `type`, `id` and `version` selects exactly the version you name. In the Python SDK:

```python
pinned_session = client.beta.sessions.create(
    agent={"type": "agent", "id": agent.id, "version": 1},
    environment_id=environment.id,
)
```

This session runs version 1 even when newer versions exist. Pinning gives you control over which version runs and lets you stage the rollout of new versions independently, for example by keeping production on version 1 while test sessions use the newer one.